**First time writing grading criteria for a Claude Managed Agents outcome. What would a reasonable starting rubric say for a pricing comparison report?**

A Markdown list of checkable criteria works. The rubric is the text that the harness grades each iteration against after you send a `user.define_outcome` event. This TypeScript starter covers the output file, sourcing, structure, freshness and completeness:

```typescript
const STARTER_RUBRIC = `# Report rubric - starter, tune the criteria
- Output is a single \`report.md\` in /mnt/session/outputs/
- Every claim cites a source URL
- Includes a summary table with one row per competitor
- Prices are current as of the run date and each row says where it was read from
- No placeholder text, TODOs, or empty sections remain
`;
```

Pass it on the event as `rubric: { type: "text", content: STARTER_RUBRIC }`, and tune the criteria to your own report. Because current prices come from the live web, the agent needs `web_search` and `web_fetch` set to `enabled: true`.